A developer building an AI-powered IDE, improving a chat interface or assembling a custom AI workflow faces the same task in each case: getting outside data and tools to the large language model. The open protocol that standardizes this connection between LLM applications and external data sources and tools is called the Model Context Protocol, abbreviated MCP. All three kinds of project can use it to give their models needed context.